How much does a cheap first try really save once the wasted tries are counted? A developer whose tool patches failing tests for browser extensions wants numbers before changing anything.

Anthropic computed them task by task from Claude Opus 5.5 runs on a subset of the SWE-bench Pro coding benchmark, varying effort, the parameter for how much the model thinks and verifies. Costs include the failed cheap attempts.

- `low`, then failures again at `high`: about 97% solved, about $0.17 USD per task.
- `medium`, then failures again at `high`: about 97% solved, about $0.24 USD per task.
- `high` for everything: 95.3% solved, $0.29 USD per task.

At `low`, 13% of tasks failed. Re-running those at `high` cost a little over half of the all-`high` policy. The approach needs a failure signal such as tests, and failed tasks take two runs' worth of time.